**How to Structure a Ticket-Classification Prompt, Following Anthropic's Example**

Anthropic's coding solutions page (claude.com/solutions/coding) shows a short prompt for classifying customer support tickets being rewritten into a longer, structured one. The original uses two template variables, placeholders named `{{CATEGORY_LIST}}` and `{{TICKET_CONTENT}}`. Asked what to improve, the user replies, "Please include a rationale for the classification." The rewrite can be rebuilt in five steps.

**Step 1: Assign a role.** The improved prompt opens, "You are an AI assistant specialized in classifying customer support tickets."

**Step 2: Wrap each input in XML tags.**

```
<category_list>
{{CATEGORY_LIST}}
</category_list>

<ticket_content>
{{TICKET_CONTENT}}
</ticket_content>
```

**Step 3: List the steps.** The example tells the assistant to read and analyze the ticket carefully, consider how it relates to each category, choose the most appropriate category and explain its reasoning process in detail.

**Step 4: Ask for analysis first.** The response structure begins with a `<classification_analysis>` section. There the assistant quotes the most relevant parts of the ticket, notes how each category relates to it, gives arguments for and against each category, and ranks the top 3 most likely categories.

**Step 5: Put the answer last.** After the analysis comes the final block:

```
<classification>
<category>Your chosen category goes here</category>
<reasoning>A concise summary of your reasoning for choosing this category</reasoning>
</classification>
```

The rationale that the user requested therefore appears twice: in full in the analysis, ahead of the chosen category, and condensed inside `<reasoning>`.